Under deadline, Kofi reached for a shortcut that had worked on his laptop: turn off git's certificate checking so the office proxy's re-signed certificates stop causing errors. He set `GIT_SSL_NO_VERIFY` on the runner, restarted it, and the clone failed again.

This is expected in a Claude Code self-hosted environment, which is in public beta on Team and Enterprise plans. Kofi's sessions use Anthropic-managed git, meaning the runner clones through Anthropic with the session's own short-lived token. On Claude Code v2.1.283 or later, the runner's own clone through Anthropic-managed git checks certificates even when `GIT_SSL_NO_VERIFY` is set, so the variable doesn't help behind a re-signing proxy.

The clone keeps failing until git trusts the proxy's certificate authority. Kofi can install that CA in the runner host's system certificate store, or point `GIT_SSL_CAINFO` at a PEM file holding it, for example `GIT_SSL_CAINFO=/etc/ssl/corp-ca.pem`.